**If I make a contractor a Workspace Limited Developer on Claude Platform, that locks them out of session content, correct?**

No, don't rely on it for that. The limits on the Workspace Limited Developer role, such as not being able to open Claude Managed Agents sessions, exist only in the Claude Console's interface. They do not apply to the API. Their purpose is to help keep members from seeing session content by accident, and they aren't a security control.

With an API key, or by using `ant auth login`, your contractor would have the same access as a Workspace Developer. The role also lets its holder create and manage API keys, so API access is part of what you would be granting.